Extra thoroughness across a Claude API session cannot be unlocked through an unlisted effort tier, since none exists beyond the published values. It is built from a documented value like `xhigh`, short system-message reminders that the mode is on, and a tool description that lets the model launch parallel subagent workflows without asking. The reminders are mid-conversation system messages, so model and platform support is required. Anthropic calls this combination an orchestration mode, and its Python example sets:

```python
EFFORT = "xhigh"
```